**Run, skip or discard: three outcomes for tool calls**

An agent holding a Claude API response with no `available` token to resume with can face three tool-related outcomes in the Resumable Messages beta. It skips the response's tool calls at `refusal`. It skips them and also throws the response away in the rare case of `schema_enforcement_failed`. It proceeds at `tool_use`, first appending the response's `content` to the turn's `assistant` message and remembering that tool calls can also sit in the turn's earlier responses. The value that selects among these is `stop_reason`.